Fatima, who builds scheduling software for gyms, plans to run several Claude Code instances side by side. She does not want to explain the project from scratch in each terminal, or hover over each one to see whether its change works.

Two things should come first. The prerequisite for parallel sessions, meaning full Claude Code instances that each work a separate task in their own Git worktree, is the CLAUDE.md file, since all sessions read it. Whatever Fatima puts there is read by every session she starts. The second item is helpful rather than required: a feedback loop that lets a session verify its own work. A session that can check itself needs less supervision from the engineer, which matters once her attention is divided among several streams.